"Custom UI Video Rendering" is a C++ example in the Zoom Meeting SDK (Windows) skill of the Zoom plugin, which sits in the partner-built folder of Anthropic's knowledge-work-plugins repository on GitHub. The meeting app it builds does five things. It creates its own Win32 window, uses `ICustomizedVideoContainer` for video that the SDK renders, shows an active speaker element that automatically follows whoever is talking, shows gallery elements for each participant, and handles screen sharing via `ICustomizedShareRender`.